# How to adjust the prompt, model and output style in Claude Code (2.1.235 to 2.1.237)

Claude Code, Anthropic's agentic coding tool for the terminal, gained several options in versions 2.1.235 to 2.1.237 that affect everyday typing and reading.

**1. Get shorter replies.** Open `/config`, go to Output style, and select "Concise". Version 2.1.237 added this built-in style. With it, Claude leads with results and skips preamble and narration, while doing the work just as thoroughly.

**2. Choose a starting model.** Set the `ANTHROPIC_DEFAULT_MODEL` environment variable, which arrived in 2.1.236, to the model that new sessions should start on. The variable supplies only the starting point. If you later pick a model with `/model`, that pick overrides the variable and persists across restarts, unlike with `ANTHROPIC_MODEL`.

**3. Catch spelling mistakes.** Turn on the optional `spellcheck` setting from 2.1.235. It underlines misspelled words in the prompt input as you type. The feature uses a spell checker that you have installed: `aspell`, `hunspell` or `ispell`.

**4. Know what Enter does with a mistyped command.** Slash commands are the commands that begin with `/`, such as `/config` and `/model`. As of 2.1.236, pressing Enter on a slash-command typo produces a report of the problem. The same is true for a command that is unavailable in the current session. Claude Code no longer runs the closest fuzzy match in either case. Prefixes and aliases still run, so those shortened ways of calling a command keep working.